**My process supervisor stopped a `claude -p` job and it exited 143 with no result. Is there a cleaner way to stop it?**

Exit code 143 is what Claude Code returns when a `claude -p` run is stopped with SIGTERM, whether that comes from `kill` or from a supervisor. The turn in progress is left unfinished, and Claude Code records no result for it.

If you want the turn to end rather than be abandoned, do one of two things before stopping the process: send SIGINT, or, if you're using the Agent SDK, call its `interrupt()` method.